# Worked Example: Planning a Fast Mode Rollout on the Claude API

A team runs a code-drafting assistant with a long cached prompt prefix and wants responses to finish sooner without giving up capability. Of the latency tradeoffs, fast mode is the first to consider: setting the `speed` field on a request keeps the same model and pays a higher price for faster output.

**Step 1: gather the current terms.** The team reads the fast mode documentation and writes down what the mode speeds up, which charges the price multiplier applies to, and what it cannot be combined with. They compare that last list with what their requests already use.

**Step 2: examine the fallback.** Their draft plan retries at standard speed whenever a fast request returns a 429, the rate-limit response. Two questions decide how well that works: how fast mode is rate-limited, and whether fast and standard speed share cached prefixes.

- If prefixes are not shared, the retry meets a cold cache as well as standard speed. The long prefix would be read uncached, adding to time to first token.
- The team therefore treats 429 handling as part of the design and includes the fallback path in its timing.

**Step 3: measure.** They time fast mode on their own drafting tasks, since the seconds saved depend on the workload. The added cost is counted against their cost limit.

**Step 4: report.** Next to the fast mode figures, the report lists what an output shape and a lower effort level gave on their own, because both reduce output tokens at no added cost.